The head of a robotics lab, Anselm, has a fixed monthly amount for his team's Claude usage. Each engineer already has a personal limit on the company's Claude apps gateway, but those separate limits do not give him one cap for the team as a whole.

Claude Code 2.1.316 added pooled group budgets to the Claude apps gateway. A pooled group budget is one monthly budget that a group's members share. It applies on top of each member's own limit, so the personal limits stay in place.

To get one, Anselm asks the gateway admin to set `pooled_budget` on the spend limits admin API for his group. His engineers then draw on the shared monthly budget while each remains under an individual limit.